**Deprecated features as of MCP revision 2026-07-28**

Revision 2026-07-28 of the Model Context Protocol (MCP) specification has six entries in the Deprecated state, which means that they remain specified but are scheduled for removal:

1. Roots
2. Sampling
3. Logging
4. Dynamic Client Registration
5. The Sampling values `includeContext: "thisServer"` and `includeContext: "allServers"`
6. The HTTP+SSE transport

New implementations SHOULD NOT adopt any of these six.